**I made a new personal Claude account with a different email. How do I upload the export from my old account so my chat history shows up?**

There's no way to do that. Data exported from Claude can't be imported into another personal Claude account, and Anthropic doesn't support migrating data between personal accounts. The export gives you a downloadable copy of your conversation data and account user data, but it can't be loaded into the new account. Joining a Team or Enterprise organization is a separate case: much of your work can move into the organization's workspace without an export, provided both use the same email address.